In a redeploy of an older self-hosted Claude Managed Agents release, `CMA_STORE__CREDENTIALS_ENCRYPTION_KEYS_RETIRING` gets its value from the new release, provided that the new release has one. `CMA_STORE__CREDENTIALS_ENCRYPTION_KEY` gets your newest encryption key. Together they hand the old server the keys from your encryption key rotation, which is the fix for the log message `sealed under a different encryption key`. Set them in the `cma-server-keys` Secret on Kubernetes or the old `.env` on Docker Compose, and start the server again.